**Q: I assumed Claude Tag just posts an answer in Slack and I have to take its word for it. How would I verify anything it says?**

You don't have to take it on trust. When Claude Tag answers a question from connected docs or from the Slack channel's history, the result always has two parts: the answer and the source it came from. That lets you open what Claude read and confirm the answer yourself. You can also write the prompt so that the evidence is explicit, by asking which doc says so or asking for a quote:

```text
@Claude what's our policy on data retention, and which doc says so?
```